An engineer at a small studio is writing the design notes for a text-adventure game whose characters are voiced by Claude Opus 5. One heading, "How the model was tested before release," holds nothing but links to forum threads and a few of his own trial runs.

Anthropic has a dedicated document that belongs under that heading: the Claude Opus 5 system card. It covers two subjects for this model, the safety evaluations and the deployment decisions. He can read it, and link to it from the notes, at this address:

https://www.anthropic.com/claude-opus-5-system-card

This card is about Claude Opus 5 specifically, the model released on July 24, 2026 and called on the Claude API as `claude-opus-5`. Since Claude Opus 5 now has legacy status and Claude Opus 5.6 is the current Opus model, the notes should state which version the linked card describes.